`waypoints/02_protocol_metadata.json` is the tracking file that Claude updates in Step 3 of Anthropic's clinical-trial-protocol skill, once the intervention file `waypoints/03_protocol_intervention.md` has been written. Four changes are made: `step_3_status` becomes "completed", `protocol_status` becomes "intervention_complete", the `sections_completed` array gains entries, and the notes are updated. In the skill's example, the relevant fields read as follows in this excerpt:

```json
{
  "protocol_status": "intervention_complete",
  "step_2_status": "completed",
  "step_3_status": "completed",
  "step_4_status": "pending",
  "sections_completed": [1, 2, 3, 4, 5, 6, 7, 8]
}
```